**Two extra directories in my Claude Agent SDK session each have a skill called `verify`. How do I allow both in the `skills` list?**

Use the prefixed name for the one that clashes. When a skill in a directory passed through `additionalDirectories` (TypeScript) or `add_dirs` (Python) shares its name with an enterprise, personal, or project skill, or with a skill in a directory added earlier, it receives a prefixed name, and the `skills` list must use that name. Suppose you add `../api` first and `../web` second, each holds `verify`, and no other `verify` skill exists. The first keeps `verify` and the second becomes `web:verify`:

```typescript
const options = { skills: ["verify", "web:verify"] };
```

The order in which you add the directories therefore decides which skill gets the prefix. This behavior requires Claude Code v2.1.309 or later.